# Decision guide: which Claude Academy item to open when an AI answer seems doubtful

The "How AI works" collection on Claude Academy has several items about the reliability of AI answers. The right one depends on what prompted the doubt.

**The answer looks polished, and you wonder whether polish means accuracy.** Open "Can you trust what AI tells you?", in the "Learning the basics" part. It starts from the reply that arrives confident, well-organized, and maybe even cited, and it asks whether such a reply can be trusted.

**You have heard that AI models hallucinate and want to recognize it.** Choose "Why do AI models hallucinate?", in the "Capabilities and limitations" part. It explains what AI researchers mean by the word hallucination, why it may occur, and which tactics you can use to spot it in your own conversations.

**You want to steer a conversation towards the truth.** "What is sycophancy in AI models?", also in "Capabilities and limitations," is the match. Besides the researchers' meaning of sycophancy, it covers when sycophancy is more likely to show up in a conversation and tactics for steering AI towards truth.

**You have no single symptom and want the broad picture quickly.** Use the tutorial "The 4 Properties of AI." It gives a full overview of the 4 properties and works as a quick reference to the things that make AI capable in some situations and limited in others.